Priya manages reporting at a marketing agency where each team works in its own workspace and handles several client accounts. She has to decide which workspace may pull reports from which account or property, how a person chooses among several accounts, and how to confirm that access ends at once when it is withdrawn.

Those three questions are the scope of `api-account-permission-planning`, a skill in the API Connections - Automations.app plugin, which Automations.app makes for the Claude marketplace. The listing says the skill designs "workspace-to-account/property authorization, multi-account selection and immediate revocation checks for API reports." Authorization here is the mapping of workspaces to the accounts or properties they may use, and revocation is the withdrawal of that access. The skill's stated job is design, so Priya would use it to plan these rules. The plugin is installed through "Add to Claude" on its listing.